A developer who wants to build agents with Claude on Google Cloud's Vertex AI can watch three on-demand webinars on the subject. General agent building is the topic of "Building agents with Claude on Google Cloud's Vertex AI". Multi-agent deployment is covered in "Deploying multi-agent systems using MCP and A2A with Claude on Vertex AI", while "Building with Advanced Agent Capabilities for Claude on Vertex AI" concerns advanced agent capabilities. All three belong to Anthropic and Google Cloud's series "Build faster with Claude on Google Cloud".